REFERENCE.md in the applying-brand-guidelines skill, from Anthropic's claude-cookbooks repository, gives the Marketing department of the fictional Acme Corporation its own sample guidelines. Marketing can use the full secondary color palette, may include approved imagery, and follows social-media-specific guidelines when they apply. The same file explains how exceptions to the brand rules work: a request is submitted to the brand team along with a business justification.